**Is there a switch to enable tool permission policies in Claude Managed Agents, and are they out of beta for any model yet?**

There is no switch: permission policies, the settings that control which agent, MCP and custom tool calls can run, are always on in the Managed Agents API. They are still in beta, and that status is the same on every model. The required beta header is `managed-agents-2026-04-01`. What you do configure is the policy for your tools, chosen from `auto`, `always_ask` and `always_allow`, and set in the agent's `tools` configuration when you create the agent or later when you update it.